Sam runs a small architecture practice on the Team plan. He limited Claude in Slack to people with accounts in his organization, yet a builder in a channel the two firms share got an answer from it.

On Team, Claude Tag's **Restrict to your organization** toggle doesn't always require sign-in in Slack Connect channels (channels shared with another company), for the other company's people or your own. To stop Claude from answering there, Sam goes to **Claude's access > Channels**, opens the **Slack** page, and on its **Advanced** tab sets **How should Claude work in channels with guests** to **Restrict**. He repeats this on each workspace's or channel's page that has its own value.

There is a side effect: Claude also stops replying in the channels with guests that those pages cover.